An equity analyst covering a mid-sized manufacturer has the filings and the financial model finished, but she wants the perspective of people who know the industry from the inside, and she does much of her analysis in Claude. A plugin called Third Bridge, listed in the Claude marketplace on claude.com under the tagline "Expert-led enhanced insights", addresses that gap. Its purpose is to bring context and insights from industry experts into financial and business analysis, so that expert views can sit alongside the numbers she already has. To get it, she opens the Third Bridge listing at https://claude.com/marketplace/plugins/third-bridge and uses the "Add to Claude" link, which opens in a new tab.